Pricing for Resumable Messages works per request. This beta feature of the Claude API lets a paused turn be resumed with further requests, and the API charges for every request of the turn that it serves. Retries are part of that count. The rates are those of the model, as listed in Anthropic's model pricing. A developer who calls Claude through a cloud platform should look up cloud platform pricing instead, because those platforms have pricing of their own.